**Q: Our company has two separate claude.ai organizations. Can the second one borrow the MCP tunnel that the first one built?**

No. A Claude Enterprise MCP tunnel serves only the organization that created it, so the second organization can't reach the private Model Context Protocol (MCP) server through the first one's tunnel. Anthropic also turns tunnels on for each organization separately, so the second organization would need the Enterprise plan and its own access request to the Anthropic account team.

That boundary is not a login check. The tunnel does not authenticate callers, so each MCP server behind it should still require authentication with OAuth.